A developer on a fleet-maintenance app has `customer-bucket-setup-gcs.tf` in an otherwise empty folder and wants to turn it into real Google Cloud resources. The file came from the Claude Console for customer-owned storage, the Enterprise Frontier Safeguards (beta) feature that holds a workspace's Sealed Safety Data in your own bucket.

Working in that folder, sign in with both `gcloud auth` commands, enable three services on the project, then initialize and apply with five variables:

```bash
gcloud auth login
gcloud auth application-default login
gcloud services enable storage.googleapis.com --project acme-claude-storage
gcloud services enable cloudkms.googleapis.com --project acme-claude-storage
gcloud services enable iam.googleapis.com --project acme-claude-storage

terraform init
terraform apply \
  -var "project_id=acme-claude-storage" \
  -var "project_number=123456789012" \
  -var "organization_id=8a3f2c1e-5b7d-4e9a-a1c6-2f4e8d0b7c35" \
  -var "bucket_name=acme-claude-retention" \
  -var "region=us-east5"
```

These values are examples. The Console dialog shows both `terraform` commands with your own. The apply creates the bucket, an `HSM` Cloud KMS key that encrypts it, custom roles, and grants to Anthropic's accounts.